**Access to Google data** is the Google Admin console step with three options for the Claude Console app of Claude Models on Google Cloud (Anthropic managed). **Specific Google data** lets the app request only the scopes the administrator specifies. **Limited** gives access to unrestricted Google services only, and suits an organization that doesn't restrict any Google services. **Trusted** opens all Google services, restricted and unrestricted, and doesn't confine the app to the scopes it requests. Pick **Trusted** only when neither of the other two can be used.